**Q: Python SDK, schema-constrained JSON from Claude. Which method, which argument?**

Call `client.messages.parse()` and set `output_format`. That is how the Anthropic Python SDK requests structured outputs, the Claude API feature that makes a response follow your JSON schema. The client is created with `Anthropic()`, and `output_format` takes a Pydantic `BaseModel` class that defines the schema. Pass the class itself, alongside `model`, `max_tokens` and `messages`. This example uses a one-field `APIResponse` model to keep things short:

```python
from pydantic import BaseModel

client = Anthropic()


class APIResponse(BaseModel):
    status: str


response = client.messages.parse(
    model="claude-opus-5-6",
    max_tokens=1024,
    output_format=APIResponse,
    messages=[
        {
            "role": "user",
            "content": "Write an API response: request req_2abc3def has an invalid email.",
        }
    ],
)
```